**I'm a claude.ai Admin on our Team plan. Is that enough to submit our connector for sign-up review?**

**Answer:** That role alone won't work. For sign-up from your connector (the **Continue with Claude** dialog box in the signing in with Claude beta), finding the connector in the Claude Console and requesting its review takes a single Claude account that holds two roles:

- The Admin role in the Console organization.
- A role that manages the listing in the claude.ai organization that owns it.

On a Team or Enterprise plan, the second role should be Owner or Primary owner. The claude.ai Admin role can't manage listings, and a custom role might not work. The two Admin roles are different things: you need the Console one, while the claude.ai one doesn't satisfy the listing requirement.